**Q: My PDF is a plain letter with no form fields at all. I take it Claude will ask me where my signature should go when I use the PDF Viewer plugin's sign command?**

That's correct. The `/pdf-viewer:sign` command in Anthropic's PDF Viewer plugin (in the anthropics/knowledge-work-plugins repository) gives Claude two ways to locate the target. When the PDF has a signature field, Claude is told to use that field's coordinates. When it has none, as with your letter, Claude is told to ask you: "Which page, and where on the page? (e.g., bottom-right of page 3)". An answer in that style, naming a page and a position on it, supplies what the question asks for.